**Q: I extracted entities from a batch of documents with Claude. Can I just load them straight into a graph, or is there a step I'm missing?**

You're missing entity resolution, the step that merges different names for the same real-world thing. Raw extraction produces overlapping mentions: one document says "NASA" and another says "National Aeronautics and Space Administration", or "Neil Armstrong" appears alongside plain "Armstrong". Loaded directly, each surface form becomes its own node, so a single concept ends up split across disconnected nodes and the graph fractures.

The Claude Cookbook knowledge graph guide (published March 23, 2026) runs resolution between extraction and graph assembly. Its Python pipeline extracts with `claude-haiku-5-5`, then has `claude-sonnet-5-5` collapse the name variants into canonical nodes before any edges are built.